**Upgrading from 0.17.0: can the migration run through our pooler?**

*We're on self-hosted Claude Managed Agents 0.17.0. Everything, including the migration, connects through a pooler in transaction mode, and we also set separate control and listen database URLs. Any problem?*

Both can make the migration or the server fail when you upgrade from 0.17.0 or earlier.

First, the migration can't go through a pooler in transaction mode. Give it a direct connection, using `migrate.database.url` in the server values file on Kubernetes or `store.migrate_database_url` on Docker Compose.

Second, your strings must all reach one database. If you set `store.control_database_url` or `store.listen_database_url`, each has to point at the same database as `store.database_url`.

If that pooler is PgBouncer, also move your servers out of transaction mode before upgrading to 0.20.0.